Someone who tracks runs with a Fitbit and logs other activity in Samsung Health or Google Fit may want Claude for Android to look at all of it together. Claude can do so because it draws on one secure place where Android aggregates data from fitness apps and wearables, and it can see data from whichever apps the person has linked there. That hub is Health Connect. Access depends on the person's permission, and the beta is open only to US users on a Pro, Max, or Ultra plan running Android 14 or later.